**I've always assumed English is the cheapest language for describing app requirements to a model. Did ChatAndBuild find that too?**

ChatAndBuild reported the opposite. According to Anthropic's case study, the no-code AI app platform found that users working in dense languages like Japanese could express complex application requirements in 40-60% fewer tokens than the English equivalents. CEO Christel Buchanan gave an illustration: "What takes 200 tokens to describe in English might only require 80-100 tokens in Japanese due to the language's information density." This is ChatAndBuild's finding, which the case study describes as an unexpected economic advantage revealed while the company was selecting Claude.